**Q: srt on Windows runs my command as a separate account, so I assumed that account alone limits writes to my `filesystem.allowWrite` list. Is that right?**

No, the separate account is not enough. In the Windows (alpha) implementation of Anthropic Sandbox Runtime (srt), the sandbox account, `srt-sandbox`, belongs to `BUILTIN\Users`. An ordinary token for it could write anywhere `Users` or `Authenticated Users` hold write access, whatever `filesystem.allowWrite` says. Such places include directories created under `C:\`, trees on data drives, and `PATH` directories outside `Program Files`. To close that gap, srt runs the sandboxed process under a write-restricted token, under which those group-held write rights do not apply.